Past responder requests and status updates on a PagerDuty incident are found in its log entries, under the types `responder_request_log_entry` and `status_update_log_entry`, because the endpoints that create them offer no GET. So says the pagerduty-api skill in Anthropic's claude-tag-plugins repository. Bringing in responders takes a `requester_id`, a `message` and `responder_request_targets` pointing to a `user_reference` or `escalation_policy_reference`, posted to `POST /incidents/{id}/responder_requests`. Updating subscribers, which depends on Status Dashboard being enabled, goes through `POST /incidents/{id}/status_updates`.